# Decision guide: choices when setting up Claude Code in a dev container

A dev container is a Docker container that holds a project's development environment. Four questions settle how Claude Code fits into one.

**Where should the container run?** It can run on your own machine or on a cloud host such as GitHub Codespaces.

**Which editor will connect to it?** The editor has to support the Dev Containers spec, as VS Code, GitHub Codespaces, JetBrains IDEs and Cursor do. Someone working in plain Vim, or another editor without that support, is outside this workflow. The installation route is the same for every supporting tool: the Claude Code Dev Container Feature. The one difference is that VS Code and Codespaces also receive the Claude Code VS Code extension from the feature, while other editors disregard that portion.

**Panel or terminal in VS Code?** Either works. The Claude Code extension panel and the `claude` command in the integrated terminal both execute in the container and share a single `~/.claude` configuration.

**Which provider authenticates you?** Running `claude` in a terminal of the rebuilt container brings up the authentication prompt, and what follows varies:

| Provider | How Claude Code authenticates |
|---|---|
| Anthropic | Browser sign-in with a Claude or Anthropic Console account |
| Amazon Bedrock, Google Cloud's Agent Platform, Microsoft Foundry | Your cloud provider credentials |

Teams in the second row have three ways to hand credentials to the container as environment variables: `containerEnv`, a Codespaces secret, or the workload identity of their cloud. Any of these is the route to take instead of mounting credential files from the host.